**Q: I've been reading key presses coming out of the browser toolset in Claude's beta Messages API, and some have plus signs while others have spaces. What's the difference?**

Both belong to the syntax of the `key` action, which presses a key or a key chord. A "+" combines modifiers with a key into one chord, as in "ctrl+a" or "cmd+shift+p". A space sequences presses one after another, so "Backspace Backspace Delete" means two Backspace presses followed by a Delete press. Common key names like "Return", "Tab", "Escape" and "BackSpace" are supported. The input type is `BetaBrowserKeyInput`, and the `tool_use` block for the action carries `name: "key"` with `toolset_name: "browser"`.